**Two small things about the Claude Code plugin in WebStorm: can it keep itself up to date, and can I silence the alert about the Claude command being missing?**

Both are covered by the plugin's general settings, found under **Settings → Tools → Claude Code [Beta]** in WebStorm and the other supported JetBrains IDEs.

For updates, turn on **Enable automatic updates**. The plugin then checks for new plugin versions and installs them automatically. An update is applied on restart.

For the alert, turn on **Suppress notification for when Claude Command is not found**. It skips the notifications about not finding the Claude command. The plugin still relies on the separately installed Claude Code CLI, so if `claude` lives somewhere the IDE can't find, enter its full path in the **Claude command** setting.